**Claude Sonnet 5.6 at `max` effort sometimes uses up all its output tokens without giving an answer. Why?**

The model's thinking draws on the same allowance as its reply. On Claude Sonnet 5.6, thinking tokens count toward `max_tokens`, so the limit can be hit before any answer is written. This is especially likely when effort, the `output_config.effort` setting that controls token spending, is at `max`.

You have two fixes. Drop to a lower effort level, or increase the limit, which can go as high as 128,000 tokens. When you set a large limit, stream the response.

The limit's name depends on the SDK language: the Java and PHP SDKs call it `maxTokens`, while C# and Go use `MaxTokens`.